A `claude -p` prompt is how the Claude Code ROI guide generates its reports. The guide's simplified example tells Claude to analyze team velocity through the Linear MCP, merge that with Claude Code metrics embedded as JSON (session count, total cost, average session duration, tool acceptance rates), and write a productivity report with visualizations.

```bash
claude -p "Using the Linear MCP, analyze our team's velocity for the last sprint and combine with these Claude Code metrics:

{
  \"claude_code_sessions\": 42,
  \"total_cost\": 103.45,
  \"avg_session_duration\": \"28.5 minutes\",
  \"tool_acceptance_rates\": {\"Edit\": 0.81, \"MultiEdit\": 0.92}
}

Generate a comprehensive productivity report with visualizations."
```